Within the open-source Claude for commerce blueprint, the shopping agent, which customers use inside your app, presents several kinds of information as UI components rendered in the conversation. Five things are shown this way: products, comparisons, plans, order status, and the cart. A customer who asks to see two finalists compared, for instance, can receive that comparison as a component placed in the chat.